A mid-tag prefill is `Assistant`-turn text, written by the developer, that breaks off inside an unfinished XML tag. In a daily sales report example for the Claude API, the prefill is:

```xml
<report>
    <summary>
        <metric name=
```

Claude's reply picks up at the attribute value:

```xml
"total_revenue">$842,567.00</metric>
```

From there it fills in the rest of the report, down to the closing `</report>` tag. This works only on models that support prefilling, a group that excludes Claude 4.6 and later models and Claude Mythos Preview.